**My SSE handler classifies blocks at `content_block_start` and never catches an update. What am I missing?**

At that moment there is nothing to classify. A progress update (beta; a note before a tool call from supported models such as Claude Sonnet 5.6) opens on the Claude API stream as a blank `thinking` block:

```sse
event: content_block_start
data: {"type":"content_block_start","index":1,"content_block":{"type":"thinking","thinking":"","signature":""}}
```

Next come `content_block_delta` events of type `thinking_delta`, then a `signature_delta`, then `content_block_stop`. Only afterwards does the tool call's `content_block_start` arrive.

Defer the decision. With thinking `display: "updates"` and the `thinking-display-updates-2026-08-18` beta, mark the block as an update as soon as one of its deltas carries text. Expect several seconds of quiet before an update at times; that pause is normal.